Whatever standards framework a math teacher follows, be it Common Core (CCSS), Texas's TEKS or some other state's system, the preferred way to name a prerequisite is the same: ask the Knowledge Graph for the predecessor of the teacher's standard code. A predecessor returned for that teacher's own framework is used word for word. In Anthropic's `k12-lesson-differentiation` skill this lookup is the first step of the prerequisite fallback chain, and Claude performs it by calling `find_standards_progression_from_standard`.